The brand-voice-enforcement skill, in Tribe AI's Brand Voice plugin for Claude Cowork, ends its workflow with a step called "Validate and Explain". Once content has been generated, Claude is to briefly highlight which brand guidelines were applied and explain the key decisions about voice and tone. It also notes any areas where the guidelines were adapted for context, and it offers to refine the content based on the user's feedback.